**Q: I'm an illustrator working through Claude Academy's AI Fluency for Creative Work course. When I'm deciding whether to hand something to AI, is there an order I should think things through in?**

Yes. The course calls this decision Delegation and divides it into three components that you apply in sequence. Problem Awareness is first, and it means getting clear on what you are really trying to solve. Platform Awareness is second, and it means understanding the tool you might use. Task Delegation is last, and it is where you assign the work. For an illustration project, you would define the problem, learn the tool, and only then decide which parts of the job to give it.